**Q: Key order in JSON is meaningless, so the order of `properties` in my schema can't affect Claude Fable 5.2's structured output. Correct?**

Order matters here. Claude Mythos Preview and models numbered 5.5 or lower, including Claude Fable 5.2, write properties in the sequence your schema lists them, required or optional. An optional property can be skipped, and once Claude writes a later property it can't return to the skipped one.

```json
{
  "type": "object",
  "properties": {
    "notes": { "type": "string" },
    "name": { "type": "string" },
    "email": { "type": "string" },
    "age": { "type": "integer" }
  },
  "required": ["name", "email"],
  "additionalProperties": false
}
```

With this schema, an output that opens with `name` can no longer contain `notes`, even if your input supplies notes. The request succeeds anyway, so no failure signals the lost value.